An API reseller offers zero data retention (ZDR) to the developers who reach the Claude API through its service. An engineer has begun a spreadsheet and review queue to decide which developers qualify. Then she learns that Anthropic told the company its customers apply to Anthropic for ZDR.

In that case the review queue is unnecessary. User profile setup, which lets Anthropic tell each end customer's traffic apart, has two paths for ZDR eligibility. End customers are the customers who use Claude through the organization's platform. On one path, the organization has to check which end customers are eligible. On the other, Anthropic has told the organization that its end customers apply to Anthropic, so the organization doesn't check them itself.

The second path depends on Anthropic having said so. Since it did here, the reseller follows the guide "Let end customers apply for zero data retention."